# Worked Example: Joining a Zoom Meeting with Component View

A developer wants a Zoom meeting inside an existing web page. The `zoom-meeting-sdk-web` skill in the partner-built Zoom plugin (anthropics/knowledge-work-plugins repository) covers two integration options of the Zoom Meeting SDK for Web: full-page Client View and embeddable Component View. This example follows the skill's minimal Component View implementation.

**Step 1: create the client.** Component View starts from `ZoomMtgEmbedded.createClient()`. The `ZoomMtg` object belongs to Client View and is not the entry point here.

```ts
import ZoomMtgEmbedded from '@zoom/meetingsdk/embedded';

const client = ZoomMtgEmbedded.createClient();
```

**Step 2: join the meeting.** After fetching `signature` and `sdkKey` from a backend endpoint and initializing the client, the code joins:

```ts
await client.join({
  signature,
  sdkKey,
  meetingNumber,
  userName,
  password,
});
```

The last field is where the skill warns of a gotcha. Component View expects `password`, written entirely in lowercase. Client View spells the same parameter `passWord`, with a capital W. A developer who copies join options from Client View code has to change that spelling, and the skill names the wrong password field among the common failure points for Component View.

**Step 3: decide whether HD features are needed.** Suppose the developer also wants participants to use virtual backgrounds. According to the skill, that depends on SharedArrayBuffer, which it lists as required for three HD features: 720p/1080p video, gallery view (25 videos), and virtual backgrounds. The skill's `concepts/sharedarraybuffer.md` document covers the HD video requirements and the COOP/COEP headers involved. Missing SharedArrayBuffer headers are another listed failure point when higher-end meeting features are expected.